Before adding a trail-conditions answer box to a hiking app, a developer wants to see web search working with Claude. So far the approach has been a throwaway script, edited and rerun with print statements to inspect what was sent and returned.

Playground in the Claude Console replaces the script. It is the tool formerly called Workbench, which became playground on August 18, 2026, and it lives at platform.claude.com/playground. It was meant to help developers understand the API and build with it.

Templates demonstrate API features such as code execution and web search, so the developer starts from a working example. Every Messages API parameter is supported, so the app's real settings can be tried there. Each run shows the full SDK request and the API response, which gives the developer a reference when writing the app's own call.